**Checking that BioRender shows up in Claude Code**

*Connected BioRender in Claude, restarted Claude Code. How do I confirm it's there? And what if I can't see it?*

Run this command in Claude Code:

```
/mcp
```

In the list that appears, find the claude.ai section and check that the BioRender connector is in it. If it isn't shown, select **Show unused connectors** at the end of that section and look again.

This check assumes the earlier setup is finished: BioRender is connected in Claude, Claude Code is signed in to that same Claude account (`/login` switches accounts), and you restarted Claude Code after signing in.